**Thinking of letting Claude Fable 5.2 plan the job and farm pieces out to other models. What's the upside, and what's the catch?**

Early testers got good results with Claude Fable 5.2 in that role, as planner and orchestrator for other models. The upside is speed: delegation can shorten work that runs well in parallel. The catch is cost. Subagents, the helper agents that the orchestrator starts, can account for a large part of what a session costs. Before you run this at scale, find out which model your subagents use by default in your harness, and confirm it's the one you intend to pay for.